**Q: Does `claude_user_role_updated` fire only for role changes, like a promotion? The name makes it sound narrow.**

A: It covers more than the name suggests. In the Claude Compliance API activity feed, `GET /v1/compliance/activities`, a `claude_user_role_updated` activity is recorded in three cases: a user's role within the organization was changed, the user was added to the organization, or the user was removed from it. The affected person is identified by two required fields, `user_email` (their email) and `user_id` (their ID). A single filter therefore returns activities of all three kinds:

```
GET /v1/compliance/activities?activity_types[]=claude_user_role_updated
```

A page can hold fewer than `limit` activities, so keep paging until `has_more` is `false`.